When a Claude Tag Bundle credential is pending approval in claude.ai, or isn't enabled there, Claude can't use it. The same condition also blocks edits through the Claude Tag API, which is in beta and open only to Claude Enterprise organizations. Your code can fetch the credential but can't modify or remove it, and people handle those actions in claude.ai. The API reports this state as a read-only credential, with the `read_only` field set to `true`.